A new hire clones the team repository and opens Claude Code in the terminal. His teammates talk about a release-notes plugin that the project turns on for everyone, yet it isn't there in his session.

The project lists the plugin in its `enabledPlugins` setting and declares where plugins come from in `extraKnownMarketplaces`. Claude Code 2.1.349 (December 16, 2026) changed interactive sessions to stop loading uninstalled plugins from a project's `enabledPlugins` when its `extraKnownMarketplaces` are set up. He has never installed this plugin, so setting up the marketplaces doesn't load it.

He has two ways forward. He can install the plugins that the project lists, or he can run this in his interactive session:

```
/reload-plugins
```